**Reusing the first host's configuration and certificate (MCP tunnels, Claude Enterprise)**

A further Docker Compose host for an existing Claude Enterprise MCP tunnel doesn't run setup, so its Compose definition, configuration and TLS material are copied from the host that was deployed first. The certificate and key need protection on arrival: mode `0600`, owner `65532`, and no transfer copy left behind. That pair is `data/tls.crt` and `data/tls.key`, and the other items to bring over are `docker-compose.yaml` and the `config/` directory.